A real-estate listing generator runs its Claude traffic through two workspaces, one for brokerages and one for property managers. The team enabled safeguards on the brokerage workspace and is puzzled that records of Anthropic personnel access never mention the other one.

That result is expected. Access Transparency, the Compliance API record of access to your data by Anthropic personnel, is scoped per workspace for platforms offering Enterprise Frontier Safeguards (EFS). Triggering it in one workspace, for example by turning on EFS there, covers only that workspace. The property-manager workspace produces no records unless Access Transparency is already on for the whole organization.

To get records for it as well, the team triggers Access Transparency in that workspace too, which is permanent. The rule applies on Claude Platform, Claude Platform on AWS, and Claude Models on Google Cloud (Anthropic managed).